Which model can run an agent that revises its work until a grader's rubric is met? A Haiku choice can be `claude-haiku-4-5-20251001` or `claude-haiku-5-5`. For Sonnet, the options are `claude-sonnet-4-6`, `claude-sonnet-5`, `claude-sonnet-5-5` and `claude-sonnet-5-6`. Opus offers `claude-opus-4-5-20251101`, `claude-opus-4-6`, `claude-opus-4-7`, `claude-opus-4-8`, `claude-opus-5`, `claude-opus-5-5` and `claude-opus-5-6`. Mythos offers `claude-mythos-preview`, `claude-mythos-5`, `claude-mythos-5-1` and `claude-mythos-5-2`, while Fable offers `claude-fable-5`, `claude-fable-5-1` and `claude-fable-5-2`. Together these are the supported models for defining outcomes in the Claude Managed Agents beta.